# The weekly-brief Command in the Common Room Plugin

Anthropic's knowledge-work-plugins repository on GitHub includes a partner-built plugin for Common Room, which connects Claude to Common Room's MCP server. One of its commands, defined in `partner-built/common-room/commands/weekly-brief.md`, produces a weekly prep briefing. The briefing draws on two inputs: the user's calendar and data from Common Room.

The file opens with front matter that states the command's purpose and its argument:

```
---
description: Generate a weekly prep briefing from your calendar and Common Room
argument-hint: [date range, defaults to next 7 days]
---
```

As the `argument-hint` line indicates, the one argument is a date range, and it is optional. Whatever range the user gives reaches the instructions through "$ARGUMENTS". When the user gives none, the briefing covers the next 7 days.

Below the front matter, the command directs Claude to one of the plugin's skills with the line "Follow the weekly-prep-brief skill:" and then lists four numbered steps. The names differ slightly: the command is weekly-brief, and the skill it follows is weekly-prep-brief.

The fourth step defines the output. Claude is told to compile one briefing that holds a week overview along with a section for each meeting, and to sort those sections by date. Two limits on length close the file: "Keep each per-meeting section tight and scannable. Total briefing should be readable in under 10 minutes." The time limit applies to the briefing as a whole.